Until last month, a seed catalog's plant-description writer ran on Kubernetes, where proof of its identity simply appeared in a file. The company now wants the service to identify itself through Okta, and the developer asks which file to read this time.

There is none unless the workload creates it. For Workload Identity Federation (WIF) on the Claude API, where an outside identity token is exchanged for a short-lived Anthropic access token, providers fall into two groups. AWS, Google Cloud and Kubernetes are platform-native: they make a token available inside the runtime through a projected file or a local metadata endpoint. Okta does not do this. The description writer therefore needs one more step. It calls Okta's token endpoint (`/v1/token` under the issuer URL) to obtain a JSON Web Token (JWT), and then passes that JWT to the Anthropic SDK as the identity token.